**Q: How big can the tree from a `ui.render` hook get before Claude Code stops drawing my mod's UI?**

One tree of elements returned by a `ui.render` hook has these limits, and a tree over any of them isn't drawn:

- **Nesting:** 32 levels below the root element
- **Elements and text children:** 20,000
- **`Raster` cells:** 262,144, counting each `Raster`'s `columns` times its `rows`
- **`Image` data:** 2 MiB of PNG or RGBA bytes across all the `Image`s

Be careful with the rows stacked above the prompt. Their elements, `Raster` cells, and `Image` bytes add up across the rows, and the totals are measured against the limits for one tree. Splitting content over several of those rows doesn't give you more room.